**Error code 2 (`Internal_Error`) when sending Zoom Video SDK commands**

Error 2, named `Internal_Error`, appearing on a command-channel send in a Linux Zoom Video SDK application points to a threading mistake. The Zoom plugin in anthropics/knowledge-work-plugins gives the cause as calling the SDK from a background thread instead of the GLib main thread. Handing the work to `g_idle_add()` moves it onto the main thread and resolves the error; the plugin's example does this inside `SendToAllFromBackground()`. The call that background threads must not make directly is `sendCommand()`.

```cpp
cmdHandler->SendToAllFromBackground(data);
```